Which calls still owe a final result, what was each one working on, and which results sit in a last message that has no reply after it? With async tools, the Claude Messages API doesn't report which calls are running, so the application keeps these answers itself. Anthropic's Python loop gives each question a dict keyed by the call's `tool_use` id: futures go in `running`, work identifiers for failed or stopped calls in `packages`, and the results of the trailing message in `last_results`. Starting a slow call fills the first two:

```python
packages[tool_use_id] = package
running[tool_use_id] = executor.submit(run_tests, package)
```